Picking a single change to test in a set of app store screenshots, and building the variant that carries it, is handled in the AppScreens plugin by the `screenshot-ab-test` skill. The Claude marketplace listing gives its scope as planning and setup for both A/B tests and campaign pages. Creating an Apple product page optimization test is part of it as well, provided that AppScreens is connected.